Mei administers a university department's agents on Google Cloud (Anthropic managed). A course has ended, and she wants to retire the notes that its teaching-assistant agent collected. She is signed in with gcloud and isn't sure where the project and workspace belong in the request.

Those notes are held in a memory store, the Claude API's beta container for agent memories. On Google Cloud (Anthropic managed), both the project and the workspace are part of the URL, and a gcloud access token serves as the bearer token:

```bash
curl https://claude.googleapis.com/v1/projects/$ANTHROPIC_GOOGLE_CLOUD_PROJECT/locations/global/workspaces/$ANTHROPIC_GOOGLE_CLOUD_WORKSPACE_ID/invoke/v1/memory_stores/$MEMORY_STORE_ID/archive \
    -X POST \
    -H 'Content-Length: 0' \
    -H 'anthropic-version: 2026-10-21' \
    -H 'anthropic-beta: agent-memory-2026-07-22' \
    -H "Authorization: Bearer $(gcloud auth application-default print-access-token)"
```

The POST carries no body. Archiving is permanent, so Mei confirms with the instructor that the ID is the right one before she sends it.